A language tutor asks a programmer friend for a small app that shows the word of the day beside her face during lessons. She wants her students to see it, but she does not want the rest of their meeting window rearranged.

Camera mode in the Zoom Apps SDK Layers API fits that request. According to the camera mode guide in the Zoom plugin of Anthropic's knowledge-work-plugins repository, camera mode affects only the individual user's camera feed. The overlay is still visible to others, because the other participants see it on that user's video. Immersive mode, the alternative, has a wider scope: it controls the entire meeting view and serves custom layouts.

Since the tutor wants a personal overlay, her friend requests the camera view when starting the rendering context:

```javascript
await zoomSdk.runRenderingContext({ view: 'camera' });
```